Logs from a roofing contractor's C# scheduling app show something odd: Claude keeps asking for the forecast, but the forecast function never fires. The trouble began when a developer added a line injecting an extra instruction each turn.

That line calls `PushMessages()` on the C# SDK tool runner (beta), the helper that usually runs Claude's tool calls for you. Calling `PushMessages()` or `SetParams()` inside the loop takes over the turn. The runner then skips its automatic append and does not execute that turn's tool calls, so the work falls to your code:

```csharp
var toolResult = new BetaToolResultBlockParam(toolUseBlock.ID)
{
    Content = await getWeatherTool.ExecuteAsync(toolUseBlock, default),
};
```

Here `toolUseBlock` is the tool call found in the response. Push both the assistant message and this result, then the extra instruction. Without those two, the conversation makes no forward progress. Take over only when the stop reason is `tool_use`.